**My event loop over a Claude Managed Agents stream never exits. What am I supposed to break on?**

Break on `session.status_idle`. A session in Claude Managed Agents (beta) emits that event when the agent has nothing more to do. In Python:

```python
with client.beta.sessions.events.stream(session.id) as stream:
    client.beta.sessions.events.send(
        session.id,
        events=[{"type": "user.message", "content": [{"type": "text", "text": task}]}],
    )
    for event in stream:
        if event.type == "session.status_idle":
            break
```

The check fills the same role as this line in a hand-written Messages API loop:

```python
if response.stop_reason == "end_turn":
    break
```

What changes is who makes the decision. In the Messages API version your code decides the loop is done, and here the session announces it.